**`event_start` (Managed Agents beta, Claude API)**

`event_start` opens a preview of a buffered event, meaning the complete event that arrives once it has been produced. Its `event` field holds only the previewed event's `type` and `id`. Zero or more `event_delta` events with the same event id follow, and the buffered event carrying that id normally concludes the preview. It is sent only on stream connections that opt in with `event_deltas[]`.

```json
{
  "type": "event_start",
  "event": {
    "type": "agent.message",
    "id": "sevt_011CZkZGPp1iBcp4kaQSihUm"
  }
}
```